**The `workspace_` pairing code in Claude Tag**

A `workspace_` code is one of the two pairing codes that Claude returns when a Slack Org Owner or Org Admin sends `@Claude connect` in a workspace of a Slack Enterprise Grid. It pairs only the workspace where that message was sent, linking it to a Claude organization so that Claude Tag can run `@Claude` there. That pairing settles which Claude organization's settings and billing apply in the channels of that one workspace.